**`{ isSent: true, channel }` from `$.ui.notify`**

`$.ui.notify` differs from `$.ui.status`, `$.ui.toast` and `$.ui.log` in the Claude Code mods API because it alone gives an answer. It resolves to `{ isSent: true, channel }` once the user's channel has written the notification to their terminal. `channel` holds the `preferredNotifChannel` value that sent it, for example `kitty` or `terminal_bell`. With `terminal_bell`, only the bell rings, with no text or title displayed. Treat `isSent: true` as "sent" rather than "seen", as terminals don't report whether they displayed it.